"Getting more out of the Claude Platform" is a session from Anthropic's Code with Claude event, listed on claude.com with a recording to watch. Its description opens with three aims: "Cut cost, manage context, boost intelligence." The session sets out to show how to put Anthropic's latest platform capabilities to work toward those aims, and the capabilities it names are prompt caching, tool search, programmatic tool calling, compaction and the advisor strategy.